An owner who fears that automated email will sound like a bot has that fear confirmed by a well-structured but generic first draft, and goes back to writing by hand. To avoid this, Claude is told to check the shared voice profile before writing, and when nothing is in it, to request either the owner's last 20 sent customer emails or three emails the owner liked. It is one extra step, and every later draft inherits it. This instruction belongs to the outreach-composer skill in Anthropic's Small Business plugin.